**My solo agent came in cheap. Is the orchestrator pattern pointless?**

*I compared a planner-plus-workers team with one frontier agent in Claude Managed Agents (beta), both using `web_search` and `web_fetch`. The single agent looked economical.*

Check whether both arms did equally rigorous work. The Claude Cookbook orchestrator-pattern notebook, whose frontier model defaults to `claude-fable-5-1`, warns that a frontier model left to its own judgment reads a single source per fact. That run is cheap, but it delivers a lower-rigor product and does not price the same work.

For a fair comparison, give the solo agent the same question and the same two web tools, and use its system prompt to demand the team's verification standard. Every fact must be verified from two independent fetches, and conflicts between sources must be re-checked and flagged. Then compare the two bills.